**Who's the root of trust for MCP tunnel TLS, and who keeps the keys?**

Claude Enterprise. I assumed Anthropic generates and stores the key material for us.

**Answer:** It doesn't hold them: the private keys of both the certificate authority (CA) and the proxy's server certificate remain with you. Trust comes from the CA certificates attached to the tunnel. During the TLS session, Anthropic checks your proxy's server certificate against those CA certificates, counting only the ones that are neither revoked nor expired. A tunnel with no CA certificate gets no connection from Anthropic.

Guard both keys closely. Either one, combined with a connect token, lets an attacker run a proxy that Anthropic trusts.